**Hi! I just became the person responsible for our company's Claude organization, and I'd much rather write code than click through settings. Which API should I be reading about?**

Read about the Admin API. Anthropic released it on November 21, 2024, to allow users to manage their organization's resources programmatically. It serves a different purpose from the Messages API, which is what your applications call to send messages to Claude. The Admin API is aimed at the organization itself, so it matches the role you've taken on. Guides written before November 21, 2024, won't mention it, because it had not been released yet.